Anthropic's EFS guide may not describe Amazon Bedrock exactly while Enterprise Frontier Safeguards (EFS) remains in beta there. Data retention on Bedrock can differ from the guide's description, and some controls can differ as well. AWS is the contact for the details of those differences, just as it is the provider of EFS access and setup on Bedrock. The caveat applies for the duration of the beta.